**Q: Where do I find the contract language behind an answer in the tabular-review workbook from Anthropic's corporate-legal plugin?**

It is stored in two places on the `Review` sheet, the workbook's main grid. Under the tabular-review skill's Excel Output Spec in anthropics/claude-for-legal, every data column is followed by a hidden column named `_source`, whose cells take this form:

```
[quote] | [location]
```

Each data cell also carries a cell comment with the same quote and location. The comment is there so that the evidence surfaces when you hover over the cell, even while `_source` stays hidden.